`go install github.com/anthropics/anthropic-cli/v2/cmd/ant@latest` is the from-source way to get `ant`, Anthropic's CLI for Claude Platform. Go 1.26.11 is the minimum version it accepts. The resulting binary is placed in `$(go env GOPATH)/bin`. When that directory is missing from `PATH`, add it with the second line below; when it is already there, the first line is enough.

```bash
go install github.com/anthropics/anthropic-cli/v2/cmd/ant@latest
export PATH="$PATH:$(go env GOPATH)/bin"
```